**Background knowledge skills that only Claude invokes**

Some Claude Code skills hold information rather than an action. An explanation of how an old system works, packaged as a skill called `legacy-system-context`, helps Claude whenever that system comes up, yet a person gains nothing from typing it as a slash command. For skills like this, the author can remove the user's ability to invoke them and leave invocation to Claude. The line that does so goes in the YAML frontmatter of `SKILL.md` and reads `user-invocable: false`.